Unlevered free cash flow, the figure a discounted cash flow model discounts, is reached from EBIT in four moves. First, tax at EBIT × tax rate is subtracted, leaving Net Operating Profit After Tax (NOPAT). Second, depreciation and amortization, modeled as a percentage of revenue, is added because it is a non-cash expense. Third, capital expenditure is subtracted, also as a percentage of revenue and typically 4-8%. Last, the change in net working capital is subtracted. Step 5 of the dcf-model skill in Anthropic's financial-services repository (model-builder plugin) prescribes this sequence.